# How to turn on PR Steward for a pilot repository

PR Steward is the Claude feature that pushes fixes to GitHub pull requests. These steps assume that the prerequisites are met and that branch rules requiring review already exist. Begin at **Organization settings > Claude Ship** (claude.ai/admin-settings/claude-ship), where the **Repositories** table shows each repository and its **Steward** setting.

1. **List the repository.** Skip this if it is already in the table. Otherwise click **Add**, connect your GitHub account if prompted, and select the repository. Click **Not now** if a dialog asks what Claude does on it. Adding a repository can start Code Review there, which is billed; you can change when reviews run or turn Code Review off for that repository.
2. **Pick the authors.** Under the **Steward** switch, set **Runs for** to **All eligible authors**. For a small pilot, choose **Listed users only** and enter GitHub usernames.
3. **Enable it for the organization.** Click the **Steward** switch, then **Turn on**.
4. **Set the monthly limit.** At **Organization settings > Usage**, under **Services**, set the limit in the **PR Steward** row. Until then PR Steward has no spend limit of its own. If you hold only the Claude Ship Admin permission, have an Owner finish this step before you continue.
5. **Enable it for the repository.** On the **Claude Ship** page, click **Edit** beside the repository and set **Steward** to **Manual (@claude steward)**. Click **Change** beside **Steward spend cap** and enter an amount in US dollars.
6. **Test it.** Open a pull request from an account that has write access and that **Runs for** covers, then comment:

```
@claude steward
```

The `claude-pr-steward-watching` label appears. A comment headed **Claude PR Steward** also appears, unless you muted PR Steward.